On a shared monorepo, a frontend engineer sees the assistant use tabs in one session and spaces in the next. Digging around, he finds that the top-level instruction file says one thing and a file someone added in a subfolder months ago says the opposite.

These are Claude Code memory files: CLAUDE.md files hold persistent instructions, and they can also be nested in subdirectories. When two instructions contradict each other, Claude may pick one arbitrarily, which explains the inconsistent results. The fix is a periodic review of the main CLAUDE.md files, the nested CLAUDE.md files in subdirectories, and the rule files in `.claude/rules/`, removing whatever is outdated or conflicting. To have Claude find such conflicts, he can run `/doctor prompt-audit` in a session. That command needs Claude Code v2.1.283 or later, with the bundled `/claude-api` skill not turned off.